An architecture firm's internal assistant has two modes. One builds client slide decks, and the other has Claude run calculations on material quantities over several turns. Both should return to the same workspace, and the Go developer is unsure how each mode should identify it.

That workspace is the container used by code execution. In the Anthropic Go SDK, `Container` is a union, `anthropic.MessageCreateParamsContainerUnion`, and the right variant depends on whether Agent Skills are in use.

The deck mode uses the `pptx` skill, so it takes `OfContainers`. This variant loads skills, and on a later request it carries the container's `ID` beside the same `Skills`. The calculation mode has no skills and takes `OfString`, which passes back only the id.

```go
// skills in use (skills is a []anthropic.SkillParams)
anthropic.MessageCreateParamsContainerUnion{OfContainers: &anthropic.ContainerParams{Skills: skills}}

// no skills (id is an earlier container id)
anthropic.MessageCreateParamsContainerUnion{OfString: anthropic.String(id)}
```

Both variants are non-beta.